`GET /v1/compliance/apps/sessions/local/{session_id}` and `GET /v1/compliance/apps/sessions/local/{session_id}/messages` are Claude Compliance API endpoints for local sessions, which run on users' machines. Both return the 404 `not_found_error` message `Local session not found.` for an unreadable session, with no hint of the reason. The session may sit outside the organizations the key can read (another parent organization included), may never have existed, may be under zero data retention, or may have had all its activity age past the retention period of the organization that ran it.